**Briefing: Research and Drafting in the Marketing Plugin for Claude**

*What it is.* Marketing is a plugin in the Claude plugin marketplace on claude.com, intended for creating content, planning campaigns and analyzing performance across marketing channels. Competitive analysis is one of its five stated areas. The other four are content creation, campaign planning, brand voice management and performance reporting.

*Competitor research.* The `/competitive-brief` command studies competitors and generates a positioning and messaging comparison. That comparison includes content gaps, opportunities and threats. The command is meant for tasks such as locating gaps in positioning and assembling sales battlecards, the competitor summaries that sales teams consult.

*Search research.* The `/seo-audit` command carries out a comprehensive audit of search engine optimization in five parts: keyword research, on-page analysis, content gaps, technical checks and competitor comparison. It suits work such as finding keyword opportunities or assessing the SEO health of a site.

*Where they overlap.* Both commands look at competitors and both report content gaps. The competitive brief does so within a comparison of positioning and messaging, while the audit does so as part of an SEO assessment.

*Drafting.* For writing new material, the plugin includes the content-creation skill, which drafts marketing content across channels. Its formats are blog posts, social media, email newsletters, landing pages, press releases and case studies. A team that finds a gap through either research command could use this skill to write a piece that addresses it.